**Improving the relevance of retrieved documents with Claude**

A developer whose retrieval augmented generation (RAG) system returns loosely related documents can add a second pass after vector search. In that pass, Claude weighs the query against the retrieved documents, taking the context and nuances of each into account, and reorders them so that the most relevant ones become the context for the answer. This technique is called reranking. Anthropic's Claude Cookbook demonstrates it in Python as Level 3, the final retrieval enhancement in its "Retrieval augmented generation" guide of July 2, 2024.